**"Test several effort levels"**

Effort level testing is a universal step when Messages API code moves to Claude Opus 5.6: try more than one level, whichever Opus or Sonnet model you start from. It is separate from the step of setting the effort level explicitly, which is listed only for Claude Opus 5, 4.8, 4.7, 4.6 and 4.5 and for Claude Sonnet 5.5 and 5. Note that Claude Opus 5.6 has a lower default effort than Claude Opus 5, Claude Opus 4.8 and Claude Opus 4.7.